**The `action` field in MCP elicitation responses**

The `action` field of an elicitation response in the Model Context Protocol (MCP), specification version 2026-07-28, reports what the user did with a server's request for information. Elicitation is the feature through which a server asks the user for input by way of the client. The field takes one of three values: `"accept"`, `"decline"` or `"cancel"`. This three-action model keeps the different user actions clearly apart. The same three values serve both elicitation modes: form mode, which collects structured data, and URL mode, which sends the user to an external URL.